# How to read web tool values from the `anthropic_beta_agents` Terraform data source

This procedure covers the value types and formats of the web search and web fetch settings that the Anthropic Terraform provider, currently in public beta, reports through its `anthropic_beta_agents` data source. All paths are relative to `items.tools.agent_toolset_20260401.configs`, and all attributes are read-only.

1. **Start with `web_search`.** Expect five attributes: `allowed_domains`, `blocked_domains`, `enabled`, `permission_policy` and `user_location`.

2. **Handle each by its type.** Treat `enabled` as a Boolean. Treat `allowed_domains` and `blocked_domains` as lists of strings. The other two are nested blocks, where `permission_policy` holds the permission policy for tool execution and `user_location` holds the approximate user location used to localize search results.

3. **Read the place names.** Within `web_search.user_location`, `city` is a String with the city name and `region` is a String with the region or state name.

4. **Read the formatted values.** The String `country` contains a two-letter ISO 3166-1 country code, written in uppercase. The String `timezone` contains an IANA timezone identifier, for example "America/Los_Angeles".

5. **Move to the tool lists of `web_fetch`.** The block `web_fetch.url_sources.server_tool_results` says which of the web_search and web_fetch tools' results contribute URLs that may be fetched. Its `except` and `only` variants each have a `tools` list. Every entry in those lists exposes one attribute, the String `name`, which identifies the tool.

6. **Keep the letter case of tool names.** The `name` value is compared exactly. Two names that differ only in upper and lower case letters are different names.